# The Code of Conduct of anthropics/k12-teacher-skills

Anthropic's GitHub repository anthropics/k12-teacher-skills holds the source code and evaluation framework for the agent skills included with Claude for Teachers. Its file `CODE_OF_CONDUCT.md` sets out how people who take part in the project are to treat one another. The text is adapted from the Contributor Covenant, version 2.1.

The document opens with a commitment: the project is to provide "a welcoming and respectful environment for everyone who participates in this project." That commitment holds regardless of age, body size, disability, ethnicity, gender identity and expression, level of experience, nationality, personal appearance, race, religion, or sexual identity and orientation.

Five expected behaviors follow the commitment. Participants are to use welcoming and inclusive language and to respect differing viewpoints and experiences. They are to accept constructive criticism gracefully, to focus on what is best for the community and the project, and to show empathy toward other community members.

These expectations cover all project spaces. The Code of Conduct names issues, pull requests and discussions, and it extends the list to any other communication channels associated with the project. A comment on a pull request is therefore held to the same standard as a post in a discussion. The scope reaches beyond the project's own channels in one case: the Code of Conduct also applies when an individual is representing the project in public spaces.